**`/clear`, `/resume`, `/branch` and `/fork` in Claude Code**

These Claude Code commands move you between conversations. `/clear` starts fresh on a new task while keeping project memory. `/resume` returns to an earlier conversation. `/branch` branches the current conversation so you can try a different direction. `/fork` copies the current conversation into a new background session. The last two both begin from the conversation you are in, but `/fork` is the one whose result is a background session.